**`--project-identifier` with the `anthropic-efs` program**

Passing `--project-identifier` and `--program-identifier anthropic-efs` to the AWS CLI command below produces an application token for a single Amazon Bedrock project. Platforms offering Enterprise Frontier Safeguards (EFS) to their end customers request a new token for each customer's project.

```bash
aws bedrock start-trusted-access-program-project-application \
  --program-identifier anthropic-efs \
  --project-identifier "$PROJECT_ID" \
  --region us-east-1
```

The response includes `applicationToken`, which the platform stores, for example in the `APPLICATION_TOKEN` environment variable. It lasts about an hour and is used to link the project to the end customer's user profile at Anthropic.